How many tokens each person consumes in Claude Code can be read from Prometheus by grouping on the user's email address. The Claude Code ROI guide in anthropics/claude-code-monitoring-guide gives the PromQL query and an example row:

```promql
sum(claude_code_token_usage_tokens_total) by (user_email)
{user_email="user@company.com"} 83215
```

A different question, how usage divides among input, output, cacheCreation and cacheRead tokens, is answered by `sum(claude_code_token_usage_tokens_total) by (type)`.